A freelance developer maintains a Python chatbot for a bicycle rental shop. Her code has always treated each reply from Claude as one piece of text. After she describes a function to Claude in her requests, some replies arrive with more than one item inside, and her display logic no longer matches what comes back.

She is seeing multi-block messages, which are part of tool use in Claude's Messages API. A text-only response holds a single text block. When Claude decides to use a tool, meaning a function described in the `tools` parameter of `client.messages.create()`, it can return an assistant message whose `content` list has several blocks, carrying both text and tool usage information.

Her code needs to treat `response.content` as a list of blocks and look at all of them, since the request to call her function arrives in that list alongside the text.